**Brief retention that leaves prompts and outputs alone**

A Claude API feature can avoid storing prompts and Claude's outputs while still needing to hold a limited piece of technical data for a short time in order to operate. Anthropic's feature eligibility tables treat this as its own category, distinct from full eligibility and from ineligibility, and identify the retained artifact by name in the Details column. In an eligibility column, the value that signals this situation is "Yes (qualified)".